`top_k`, `top_p` and `temperature` are rejected by the Claude Messages API starting with API version `2026-10-21`. Sending any one of the three returns a 400 error, and this holds on every model. A request should omit them and use prompting to guide Claude. This Python SDK call includes none of them:

```python
message = anthropic.Anthropic().messages.create(
    model="claude-opus-5-6",
    max_tokens=1024,
    messages=[{"role": "user", "content": "Hello, Claude"}],
)
```